**Q: The walkthrough I read described a popup for creating a Claude Code scheduled task, but I got a whole page called "New scheduled task". What do I fill in?**

That is the full-page form for cloud scheduled tasks (formerly routines, now in research preview), which can open in place of the dialog. It has four fields:

- **Name**: enter one.
- **Instructions**: write the prompt. The same box holds the model, the effort level if the model offers one, the repositories and the environment.
- **Select a trigger**: choose **Schedule**, **GitHub event** or **API**. Click **Add another trigger** to combine several.
- **Connectors**: every connector you have connected is included by default, so remove the ones this task doesn't need.